A project with several steps may call for a different MCP server, skill or plugin at each one. Finding the right tool for every step, and verifying it, is what the Claude Marketplace listing for KitScout says that plugin does. The same listing adds a second function for tools already in place: on the user's request, KitScout checks the agent tools the user has.